**Controlling how a session gets its title**

Sessions in the Claude Agent SDK for TypeScript can receive an automatically generated title. Starting with release 0.2.110, that automatic step took `CLAUDE_CODE_DISABLE_TERMINAL_TITLE` and `CLAUDE_CODE_DISABLE_NONESSENTIAL_TRAFFIC` into account. A caller who wants to name the session directly, with no generation step at all, gained a way to do so in release 0.2.113: passing the `title` option to `query()`.